The IB Terminology Reference of the ib-check-deck skill, part of the pitch-agent plugin in Anthropic's anthropics/financial-services repository, lists first-person phrasing among the language patterns to avoid in investment banking (IB) materials. Its example is "We think...", which becomes "Management believes...". The reference also accepts the passive voice as a way to rewrite such a sentence.